**Matching Compose stop times to MCP tunnel shutdown settings**

Anyone reviewing `shutdown_timeout` in the proxy config or `drain_timeout` in the client config of a Claude Enterprise MCP tunnel should look at the related Docker Compose value as well. The reference deployment allows `mcp-proxy` 35s to stop, more than its `shutdown_timeout`, and allows `tunnel-client` 70s, more than its `drain_timeout`. Each service declares that allowance in `docker-compose.yaml` with the key `stop_grace_period`.